**How to opt in to cache diagnostics**

Learning why a prompt cache missed on the Claude API requires an opt-in from the developer. That opt-in is made in the Messages request itself, by adding one object to it. The feature being switched on is cache diagnostics, which Anthropic has moved out of beta, and the object to include has this name:

```
diagnostics
```

A request that leaves this object out has not opted in, and no fingerprint is stored for it.